The `verify` skill for the computer-use-demo in Anthropic's claude-quickstarts repository names three useful probes to try against the demo's Streamlit UI. The first pairs an older model with a newer tool version, and the expected result is a clean 400 in the error box, not a crash. The second toggles Thinking to Off before the first message is sent. The third switches models in the middle of a session.